A new account executive hears that her company has a proposal-writing add-on for Claude, but it isn't in her list. She also wants to reword one of its instructions to match how she writes.

In an organization on a Claude Team or Enterprise plan, members browse the plugins that owners distribute on the Discover tab in Customize > Plugins. Plugins set to "Installed by default" or "Required" land in a member's list automatically. A plugin set to "Available to install" waits on Discover until the member adds it, so that tab is where she should look. If it isn't there either, it may be set to "Not available," which hides it entirely.

Rewording it herself isn't possible. Members can't edit organization-managed plugins, a rule that prevents conflicting changes to shared tooling.